`customer-bucket-setup-gcs.tf` creates grants that give Anthropic's accounts access to your Google Cloud bucket for customer-owned storage in Enterprise Frontier Safeguards (beta). Once this Terraform file is applied, allow 10 minutes for those grants to take effect. Claude Console users then click **Test setup** and wait until it shows **Ready**. If you're working through the Admin API, activate the bucket at that point instead.